`claude --bg` starts a Claude Code session in the background and then prints its short ID, followed by the `--name` value if one was given, along with the commands for managing it:

```text
backgrounded · 7c5dcf5d · flaky-test-fix
  claude agents             list sessions
  claude attach 7c5dcf5d    open in this terminal
  claude logs 7c5dcf5d      show recent output
  claude stop 7c5dcf5d      stop this session
```

If the service that hosts background sessions isn't running yet, `Starting background service…` may appear above this output. The `claude agents` command opens agent view, which is in research preview.